Delete Bundle Credential (`DELETE /v1/organizations/claude_tag/bundles/{bundle_id}/credentials/{credential_id}`, a beta endpoint of the Claude API) has two effects worth keeping apart. On the Claude Tag side, the credential stops being sent within about a minute of the deletion. At the service the credential was for, nothing is revoked: the endpoint leaves the secret there as it was.